**I'm listing what our inference hook doesn't see. Which Anthropic-run features go on that list?**

Four features that Anthropic runs for an organization make their own model calls: Claude Approvals (beta), Claude Security scans (beta), Code Review (research preview) and smart reports. Those calls aren't governed requests, so Inference hooks, the Claude Enterprise feature that asks your AI security server for allow or deny verdicts, don't send them to your endpoint. The excluded calls include these four.

Your organization sees the results of the calls but not their transcripts. Some related user activity is still governed, such as a local `/code-review` in Claude Code.